**Claude Code Managed Settings by RBAC Group**

The Claude beta API lets an organization manage Claude Code managed settings through endpoints under `/v1/organizations/claude_code/managed_settings`. They cover three things: an organization-level configuration, settings attached to individual RBAC (role-based access control) Groups, and a set of default settings.

The configuration consists of the managed settings mode and the RBAC Group order. A `GET` to `/v1/organizations/claude_code/managed_settings/configuration` retrieves both. A `POST` to the same path changes the mode, the order, or the two together, and it does so in one atomic write.

Group-level settings sit under `rbac_groups`. Calling `GET /v1/organizations/claude_code/managed_settings/rbac_groups` lists the RBAC Groups that have Claude Code managed settings, with the highest-precedence group first. A single group is addressed by its ID:

```
GET    /v1/organizations/claude_code/managed_settings/rbac_groups/{rbac_group_id}
POST   /v1/organizations/claude_code/managed_settings/rbac_groups/{rbac_group_id}
DELETE /v1/organizations/claude_code/managed_settings/rbac_groups/{rbac_group_id}
```

`GET` retrieves the group's settings, and `POST` creates or replaces them. `DELETE` has two effects: it deletes the settings and also removes the group from `rbac_group_order`.

The default settings cover everyone else. In `rbac_groups` mode, members who belong to no RBAC Group in `rbac_group_order` receive the default Claude Code managed settings. These are retrieved with `GET /v1/organizations/claude_code/managed_settings/rbac_group_default`. A `POST` to that path sets or replaces the defaults, and sending `null` clears them.